**Q: Signed in to our org fine, then got `Could not load AWS credentials` in Claude Code. Doesn't the org login hand me those?**

Not by itself. In Claude Code signed in to an Enterprise Admin Console organization, `Could not load AWS credentials` means you have no working credentials for your organization's cloud provider. The equivalent message for Google Cloud or Azure means the same thing.

Each developer needs their own cloud credentials, unless they sign in to an Amazon Bedrock proxy through the identity provider, or Claude Code signs them in with in-app Google, Workforce Identity, or Entra ID sign-in. The console's **Connection** page can name an AWS profile, credentials file, or helper script, but it must already be on your computer. Ask your administrator how to get credentials.